`memory/glossary.md` is the full glossary in the memory system of Anthropic's productivity plugin (repository anthropics/knowledge-work-plugins). The plugin's memory-management skill tells Claude to add an entry there whenever a user says "remember this" or "X means Y" about an acronym, a term or a piece of shorthand. If the item is frequently used, Claude is also to add it to the Quick Glossary in CLAUDE.md, the short working-memory file that it checks first.